A developer at a brewery-inventory startup is writing input checks for a form that requests past Claude usage. The draft accepts bare dates like `2026-09-01` and any year at all.

The Usage and Cost Analytics API (beta; `GET /v1/organizations/analytics/usage` and `/cost`) is stricter. Timestamps are RFC 3339 with a UTC offset, such as `2026-09-01T00:00:00Z`. `starting_at` is inclusive and `ending_at` is exclusive, so a report for September 1 alone looks like this:

```
starting_at=2026-09-01T00:00:00Z&ending_at=2026-09-02T00:00:00Z
```

The form should test `starting_at` twice. It must fall on or after January 1, 2026, and it must also lie within the last 456 days. The first bound is fixed, while the second moves forward daily, so the later of the two is the earliest allowed start.